**`AGENTS.md` in the MCP project**

`AGENTS.md` is a file in the `modelcontextprotocol/modelcontextprotocol` repository, the specification repository of the Model Context Protocol (MCP). AI agents that contribute to the project must follow it. The file limits when agents can open issues and pull requests, and it can be read at https://github.com/modelcontextprotocol/modelcontextprotocol/blob/main/AGENTS.md. Human contributors who use AI help have a related duty to disclose that assistance.